A marketing lead complains that the reviews she gets from a legal tool could have been written for any company. The cold-start-interview skill of the product-legal plugin, in Anthropic's claude-for-legal repository, explains why this happens. Every command in the plugin reads from the configuration that the setup interview writes. A generic configuration means a default risk calibration, a default review framework and a default escalation matrix, so the output is generic too.

The fix is to tell the plugin how the company calibrates risk, in particular what counts as a P0 blocker (an issue that stops a launch) versus an FYI. According to the skill, that is the difference between "a product-legal AI tool" and "a tool that knows your house framework." The more specific the interview answers, the more tailored the outputs.